Mod authors who relied on `bold` have a newer option as of Claude Code 2.1.299, which deprecated it in favor of `weight`. That replacement arrived together with `size`, `mono` and `tabular`, and all four belong to a mod's `Text`. For spacing, the release introduced steps identified by name, from `xs` up to `xl`, and those belong to a mod's `Box`. A mod is an extension that hooks into Claude Code.